**Q: Is there anything for Claude that can help me plan a surf trip? I've only ever used it for work stuff.**

Yes. The Claude marketplace lists a plugin called Supersurf, which is built around the question of where and when to surf. Its listing sums up the coverage in one line: "Where and when to surf: forecasts, tides, spots and surf schools." That gives you four subjects it deals with, namely the forecast, the tides, the surf spots themselves and the schools that teach surfing. The developer who makes Supersurf is named "system operator". If you are browsing the marketplace by category, you will find the plugin filed under two of them, Travel and Trips.

**Q: Supersurf shows "Verified" on its Claude marketplace listing. I take that to be about who the developer is. Correct?**

That reading is right. Verified is the developer tier shown for the Supersurf plugin, and the Claude marketplace explains the label this way: "Verified plugins come from developers whose identity Anthropic has verified." For Supersurf, the surf-planning plugin that covers forecasts, tides, spots and surf schools, the listing names the maker as "system operator". Putting the two together, the Verified tier tells you that Anthropic has verified the identity of the developer behind Supersurf. The label as defined speaks to the developer's identity.

**Q: The Supersurf plugin is just a single connector, right? Nothing else in the package?**

Not quite, because the Supersurf plugin for Claude includes two components. The first is the connector you have in mind. It carries the name Supersurf and connects to mcp.supersurf.app. The second is called supersurf-forecast, and it directs Claude to answer where and when to surf, a spot's forecast and tides, and the surf schools near that spot, using Supersurf's forecasts. Both appear under "What's included" on the plugin's Claude marketplace listing, so adding the plugin to Claude covers the connection to mcp.supersurf.app as well as supersurf-forecast.

**Q: I noticed something called supersurf-forecast inside the Supersurf plugin for Claude. What is it for, and what sort of question is supposed to bring it into play?**

supersurf-forecast is the part of the Supersurf plugin that tells Claude what to answer about surfing and where the answers come from. It covers where and when to surf, the forecast and tides for a given spot, and the surf schools near that spot, all drawn from Supersurf's forecasts. Its description says to use it when a person asks where or when to surf, or how the waves or wind look at a spot. A request such as "Where should I surf this weekend?" fits the first case, and a question about how windy a particular spot looks fits the second.